# Session-scoped scheduled tasks in Claude Code

A session-scoped scheduled task is a prompt that Claude re-runs automatically on an interval inside one Claude Code session. Such tasks are created with the `/loop` bundled skill and the cron scheduling tools. Typical uses are polling a deployment, babysitting a pull request, checking back on a long build, and leaving a one-time reminder for later in the session.

`/loop` accepts an interval and a prompt, and each is optional. Supplying both, as in `/loop 5m check the deploy`, puts the prompt on a fixed schedule. Supplying only a prompt, as in `/loop check the deploy`, lets Claude choose the wait on every iteration. With just an interval, or with a bare `/loop`, Claude Code runs its built-in maintenance prompt, unless a `loop.md` file with your own default prompt exists, in which case that file is used.

The lifetime of these tasks is tied to the session. Resuming with `--resume` or `--continue` brings back tasks that have not expired, though some tasks are excluded from restoration. Scheduling that has to survive independently of any session belongs in a cloud scheduled task, a Desktop scheduled task, or GitHub Actions.

Two neighboring features cover needs that an interval fits poorly. Channels handle events as they happen, so a CI system can push a failure straight into the session with no polling. The `/goal` command keeps a session working turn after turn toward a condition, where `/loop` works on a timer.